Marcus administers software for a logistics company that uses Claude Desktop through Amazon Bedrock. He had configured the app with chat on and Claude Cowork off, and now dispatchers report that their messages are starting Cowork sessions even though he changed nothing.

The cause is a setting that Marcus never set. In current versions of Claude Desktop used through Amazon Bedrock, Google Cloud, or Microsoft Foundry, an unset `desktopHome` reads as `standard`. That value turns on unified Claude, which combines chat and Claude Cowork in one message box. As a result, an organization whose configuration had chat on and Cowork off now gives its users Cowork too. To control unified Claude, Marcus can use the Unified Claude switch in the Enterprise Admin Console, or set `desktopHome` through MDM or a bootstrap server.